# Worked example: tuning a research assistant moved from Claude Opus 4.7 to Claude Opus 5.6

A team runs a Messages API assistant that researches a topic, writes a report, and estimates how long the follow-up work will take. After setting the model ID to `claude-opus-5-6`, they make four adjustments.

**The context header goes.** Their requests carried a beta header for the 1M token context window. Claude Opus 5.6 serves that entire window without one, so they remove it. Code coming from Claude Opus 4.6 should do the same.

**Effort is measured again.** The setting `output_config.effort` takes a named level, and one level does not represent equal thinking on every model. The team begins at `medium`, runs its own sample tasks at several levels, and records quality, cost, and latency. Suppose they pick `xhigh` for the hardest reports.

**The token limit follows.** Thinking on Claude Opus 5.6 draws on `max_tokens`, and a small value can cut a long turn short. The starting points are 128,000 for agentic coding or 64,000 for other work at `xhigh` or `max` effort. Report writing at `xhigh` is other work, so they set 64,000 and stream the response.

**The prompt gets a review.** Measured against Claude Opus 5.5, Claude Opus 5.6 is more concise in its writing, can read more during research, and can call tools ahead of stating a plan. The team checks its instructions on each point. Because Claude Opus 5.6 usually estimates time as though it were doing the job, they add one line: "Our analysts will do the follow-up work, so estimate time for people."